Two engineers on a platform team have different complaints about their Claude Code sessions. Marco has Claude check CI over and over on a timer and wishes the session simply heard about a failure when it happened. Lena wants Claude to keep working on a migration until the tests pass, without waiting for a clock to tick.

Neither need is a match for `/loop`, the Claude Code command that re-runs a prompt on an interval. Marco should use Channels, the Claude Code feature for reacting to events as they happen instead of polling. With Channels, his CI can push the failure into the session directly. Lena should use `/goal`, which keeps the session working turn after turn toward a condition rather than on an interval. Passing tests is the condition she is working toward.